**Q: I added `stream: true` to my tool runner, and the things coming out of the loop aren't messages anymore. What are they?**

They are `BetaMessageStream` objects. With `stream: true`, iterating the runner from `anthropic.beta.messages.toolRunner()` in the Anthropic TypeScript SDK yields streams instead of finished messages. Loop over each stream for its events, and call `finalMessage()` for its message:

```ts
const runner = anthropic.beta.messages.toolRunner({
  model: 'claude-sonnet-5-6',
  max_tokens: 1000,
  messages: [{ role: 'user', content: 'What is the weather in San Francisco?' }],
  tools: [weatherTool],
  stream: true,
});

for await (const messageStream of runner) {
  for await (const event of messageStream) {
    console.log('event:', event);
  }
  console.log('message:', await messageStream.finalMessage());
}

console.log(await runner);
```

`weatherTool` stands for any runnable tool made with the SDK's beta tool helpers. As in the non-streaming case, `await runner` gives the final result.